While drafting next year's roadmap, an engineering manager writes down an assumption: once a piece of the Model Context Protocol (MCP) specification is marked for retirement, her team always gets a full year to move off it.

That assumption needs one exception. The MCP Feature Lifecycle and Deprecation policy sets a minimum deprecation window of twelve months, but it also allows expedited removal, which shortens the window when the feature presents an active security risk. Such a risk is a vulnerability with a published security advisory or documented in-the-wild exploitation and no in-place mitigation. Even then there is a floor: at least ninety days must separate the feature becoming Deprecated from its earliest removal. Her roadmap should treat twelve months as the normal minimum and ninety days as the shortest notice possible.